A platform engineer is writing a bash script that a Claude Code plugin runs as a hook. Many projects will never configure the plugin, and in those projects the script should do nothing.

The plugin-settings skill in Anthropic's plugin-dev toolkit gives an order of steps for this. Set the path of the state file, run `exit 0` at once if the file doesn't exist because the plugin is not configured, parse the YAML frontmatter, run `exit 0` if `enabled` is not `"true"`, and only then use the other settings.

```bash
#!/bin/bash
set -euo pipefail

STATE_FILE=".claude/my-plugin.local.md"

if [[ ! -f "$STATE_FILE" ]]; then
  exit 0  # Plugin not configured, skip
fi

FRONTMATTER=$(sed -n '/^---$/,/^---$/{ /^---$/d; p; }' "$STATE_FILE")
ENABLED=$(echo "$FRONTMATTER" | grep '^enabled:' | sed 's/enabled: *//' | sed 's/^"\(.*\)"$/\1/')

if [[ "$ENABLED" != "true" ]]; then
  exit 0  # Disabled
fi
```

The skill's complete working example is `examples/read-settings-hook.sh`.